**What to write first when creating an Agent Skill**

A new Agent Skill needs an identifier, a statement of when to use it, and instructions for the agent. The first two go at the very top of the file, enclosed by `---` lines. For a dice-rolling skill they look like this:

```markdown
---
name: roll-dice
description: Roll dice using a random number generator. Use when asked to roll a die (d6, d20, etc.), roll dice, or generate a random dice roll.
---
```

That enclosed block is the frontmatter. The instructions follow it in Markdown, and together the two parts make up a minimal `SKILL.md` file.